The task queue behind a neighborhood newsletter service already puts failed jobs back in line, so the maintainer wants each Claude call to fail at once and let the queue handle it. One call is different: the monthly digest runs outside the queue and deserves extra attempts.

The `max_retries` option of the Anthropic Python SDK covers both needs. Its default is 2. Passing `0` to the client constructor disables retries for every request made with that client, and `with_options()` supplies a different value for a single request.

```python
from anthropic import Anthropic

client = Anthropic(max_retries=0)  # default is 2

digest = client.with_options(max_retries=5).messages.create(
    max_tokens=1024,
    messages=[{"role": "user", "content": "Draft the March digest intro."}],
    model="claude-opus-5-6",
)
```

The digest request may be retried up to five times, while the queued jobs that use `client` directly make one attempt each.